**Reading the `json` and `jsonschema` tags of a tool input struct**

The `json` and `jsonschema` tags on a Go struct field together define one property of a tool's input schema in the Anthropic Go SDK's beta tool runner.

```go
type GetWeatherInput struct {
    City string `json:"city" jsonschema:"required,description=The city name"`
}
```

From this field the SDK generates a property named `city`, marks it required, and gives it the description "The city name". The struct replaces a hand-written JSON schema, so the developer maintains only the Go type.